Claude Managed Agents can use an MCP server that sits behind an MCP tunnel, the Claude Platform research preview feature that routes traffic to MCP servers in your private network. You add the tunneled server to an agent at the point of creating a session, once the tunnel stack is running in your network. Managed Agents is not the only option, as those same servers are also callable from the Messages API.